**Protected resource metadata for a Claude connector at `/mcp`: root well-known path, or something else?**

Serve it at both. Protected resource metadata is the RFC 9728 document that tells Claude which authorization server issues tokens for your MCP endpoint. A server that uses lazy authentication should publish it at `/.well-known/oauth-protected-resource/<your-mcp-path>` and at `/.well-known/oauth-protected-resource`. When the MCP URL has a path such as `/mcp`, clients try the path-suffixed form from RFC 9728 section 3.1 first.

The TypeScript Express example uses one function to build the document and two routes to serve it:

```ts
app.get("/.well-known/oauth-protected-resource", (_req, res) => {
  res.json(protectedResourceMetadata());
});

app.get("/.well-known/oauth-protected-resource/mcp", (_req, res) => {
  res.json(protectedResourceMetadata());
});
```